Two services at a property-insurance quoting company call Claude with different dated versions of the tool that lets it run code. Both will soon generate PDF quotes, and the team lead wonders whether they must first agree on one version.

They do not have to. PDF generation comes from Agent Skills, which are listed in `container.skills` of a Claude Messages API request and require the code execution tool. Any current version of that tool satisfies the requirement. Skills work with `code_execution_20260521`, and they work with other versions such as `code_execution_20250825`. In Python, either setting is valid:

```python
tools=[{"type": "code_execution_20260521", "name": "code_execution"}]
```

```python
tools=[{"type": "code_execution_20250825", "name": "code_execution"}]
```

When a service picks a different version, its `type` string must be the one listed on the code execution tool page of the Claude Platform documentation. The model in each service must support the code execution tool.